To show an authorization number and the period for which an authorization is valid, a letter template needs three tokens. The start of the period comes from `[VALID_FROM]` and the end from `[VALID_THROUGH]`, each formatted as MM/DD/YYYY, while the generated number comes from `[AUTH_NUMBER]`. They are the approval-only placeholders of the Prior Authorization Review skill, the Claude Code skill for health insurance payers in the anthropics/healthcare repository.